**Q: I've managed support teams for years, and I always ask vendors the same thing: where do the humans fit? What's the Gradient Labs view?**

Gradient Labs, which builds AI customer support for financial institutions on Claude, envisions AI taking on repetitive tasks while human agents concentrate on complex, relationship-building work. Dimitri Masin of Gradient Labs put it this way in Anthropic's case study: "AI handles the repetitive and often tedious aspects of customer support, freeing human agents to focus on more complex issues and providing exceptional, above-and-beyond service, similar to the early days of Monzo." Masin was at Monzo when he, Neal Lathia and Danai Antoniou recognized the pattern in support automation that shaped the company's focus.